On a `tool_addition` block, `cache_control` is an either-or choice. With the Claude API beta `inline-tools-2026-09-15`, which defines tools inside `role: "system"` messages, the prompt caching marker can be set on the block itself or within the tool's `definition`, and setting it in both is not allowed. A further limit applies to deferred definitions, those with `defer_loading: true`: the marker must never be placed on one.